**`budget` is attached at creation only**

`budget`, the optional spend cap on a Claude Managed Agents session (beta), has exactly one point of entry: the request that creates the session. A session created without it cannot gain one later, and an attempt to add one returns a 400 error. The restriction applies to attaching only. Once a session has been created with a `budget`, its cap may be changed or removed at any time.